Bulk price changes in a ticketing dashboard are supposed to wait for the venue manager's yes or no. The dashboard shows Approve and Reject buttons, and the developer has to decide what those buttons send to the Claude Managed Agents session behind it.

Both buttons map to `user.tool_confirmation`, the event that approves or denies a tool call that paused for approval. It is sent to `POST /v1/sessions/{id}/events`. While the answer is outstanding, the session sits idle with `stop_reason: requires_action`.

A call can pause in two cases. One is `always_ask`, which suits the price-change tool. The other is `auto`, when the server reached no determination about the call. A dashboard that draws its buttons only for `always_ask` tools would leave that second kind of pause unanswered, so the handler should cover both.